An error-free test run does not prove that a migration to Claude Sonnet 5.6 preserved behavior. Consider Messages API code from Claude Haiku 4.5, Claude Sonnet 4, Claude Sonnet 4.5 or Claude Sonnet 4.6 that never mentioned thinking. Those models ran such requests without thinking, while Claude Sonnet 5.6 accepts them and runs them with thinking. The requests affected by this silent change are the ones that leave out the `thinking` field, spelled `Thinking` in the C# and Go SDKs.